# How to move from PeakVI results to motifs and gene activity

PeakVI is a deep generative model for scATAC-seq (single-cell chromatin accessibility) data. The reference file `atac_peakvi.md`, part of the scvi-tools skill in Anthropic's bio-research plugin, describes two follow-up analyses for use after differential accessibility has been tested.

**1. Export the significant peaks.** Motif analysis starts from two tables: `da_sig`, which holds the significant differentially accessible peaks, and `peak_bed`, which holds peak names parsed into `chrom`, `start`, `end` and `peak` columns. Write the matching rows to a tab-separated BED file with no header and no index:

```python
sig_peaks = da_sig.index.tolist()
peak_bed_sig = peak_bed[peak_bed['peak'].isin(sig_peaks)]
peak_bed_sig.to_csv("significant_peaks.bed", sep='\t', index=False, header=False)
```

**2. Run a motif tool.** HOMER, MEME and chromVAR are the three named options. For HOMER the reference supplies a command:

```
findMotifsGenome.pl significant_peaks.bed hg38 motif_output/ -size 200
```

**3. Score gene activity.** This step requires peak-gene annotations, passed as a dict that maps peaks to genes. The function `compute_gene_activity(adata, peak_gene_map)` loops over the genes and, for every cell, adds up the accessibility of the peaks assigned to each gene:

```python
def compute_gene_activity(adata, peak_gene_map):
    from scipy.sparse import csr_matrix

    genes = list(set(peak_gene_map.values()))
    gene_matrix = np.zeros((adata.n_obs, len(genes)))

    for i, gene in enumerate(genes):
        gene_peaks = [p for p, g in peak_gene_map.items() if g == gene]
        if gene_peaks:
            peak_idx = [list(adata.var_names).index(p) for p in gene_peaks if p in adata.var_names]
            if peak_idx:
                gene_matrix[:, i] = np.array(adata.X[:, peak_idx].sum(axis=1)).flatten()

    adata_gene = ad.AnnData(
        X=csr_matrix(gene_matrix),
        obs=adata.obs.copy(),
        var=pd.DataFrame(index=genes)
    )

    return adata_gene
```

The return value is a new AnnData object. Its matrix is a sparse `csr_matrix` of cells by genes, and its `obs` is a copy of the cell annotations from the peak data.